**Four failing requests and what each status means**

Each entry starts from a response that a Claude API integration might log, then traces it to a July 2026 change.

**409 when updating a Claude Managed Agents agent.** The request supplied a `version` that did not match the agent's. This is optimistic concurrency: the update goes through only if the version you send matches. On July 22, 2026, `version` became optional on agent updates. Keep sending it when several writers share an agent and a conflict should stop the write. Omit it when the update should apply unconditionally.

**400 on any memory store endpoint with two beta values.** The request carried both `managed-agents-2026-04-01` and `agent-memory-2026-07-22`. The second value, added July 2, 2026, replaced the first on these endpoints, and the pair is rejected. Send only the newer one.

**400 on `GET /v1/memory_stores/{memory_store_id}/memories` with one beta value.** Check `depth`, which under `agent-memory-2026-07-22` must be `0`, `1` or absent. Review the other parameters too. `path_prefix` has to end with `/` and matches whole path segments, not substrings. `order_by` and `order` are ignored in favor of a stable server-defined order. Cursors obtained without the header aren't valid with it, so pagination restarts from the first page. Reverting the header is not a fix, because `managed-agents-2026-04-01` was scheduled to take on the same list behavior on July 22, 2026.

**An error from a path under `/v1/experimental/`.** On July 17, 2026, Anthropic announced that the experimental prompt tools APIs would be retired with the legacy Workbench on August 17, 2026. The affected endpoints were `/v1/experimental/generate_prompt`, `/v1/experimental/improve_prompt` and `/v1/experimental/templatize_prompt`. Requests to them return an error after removal, so remove the calls instead of retrying them.